**The `ask-session` value of `orgPluginSettings[].tools.permission`**

`ask-session` was a new value that `orgPluginSettings[].tools.permission`, a field in Claude Desktop's managed configuration, began to accept in v1.21459.0 on 2026-07-14. In that release it did not yet deliver once-per-session approval, because that flow had not been enabled. Claude Desktop accepted the value and treated it as `ask`, which meant a prompt on every use.